**Q: What happens inside the agent between my typing "Roll a d20" and getting a number back from a dice-rolling Agent Skill?**

Two stages take place, activation and then execution.

During activation, the agent matches your request to the skill's `description`, the field in `SKILL.md` that says when to use the skill. It then loads the full body of `SKILL.md` into context.

During execution, the agent follows the instructions in that body and adapts them to your request. For `roll-dice`, the body includes this bash command:

```bash
echo $((RANDOM % <sides> + 1))
```

Since you asked for a d20, the agent replaces `<sides>` with 20 and runs the command, possibly asking your permission first. The result is a random number between 1 and 20.